`claude_tag_metrics.active_message_count`, the tally of Slack messages that made a user active in Claude Tag, is typed as a number or null in the Claude API's List User Activity response (`GET /v1/organizations/analytics/users`, Claude Enterprise plan, `read:analytics` scope). It is null whenever Claude Tag data cannot be read for the request. When the data is readable, a row filtered by project shows 0, while any other row shows null if none of the days it covers was measured.